# How to cut the input cost of a Claude API agent's prefix

The prefix is the system prompt and tool definitions that an agent resends on each call. These steps use Anthropic's Python SDK.

**1. Measure it.** `count_tokens` reports a request's size in `.input_tokens`:

```python
size = client.messages.count_tokens(
    model=MODEL,
    system=SYSTEM_PROMPT,
    tools=TOOLS,
    messages=[{"role": "user", "content": question}],
).input_tokens
```

Run it again after each trim of prompts or tool definitions to track progress.

**2. Remove volatile values from cached blocks.** Prompt caching reuses a prefix only if it is byte-identical. A `datetime.now().isoformat()` stamp atop a system block marked with `cache_control` forces a cache write on every call and yields no reads. Keep the system prompt fixed and put the timestamp in the user message. The Claude Cookbook's cost optimization guide (August 9, 2026) recorded this move on a prefix of about 13K tokens: two calls dropped from $0.1712 to $0.0966, or 44%, as the second call read 12,969 cached tokens.

**3. Order content from stable to variable.** In the same guide, three insurance-claim requests shared a manual and each added a claim packet of about 1.1K tokens. With the manual first, the cache breakpoint after it and the packet last, they cost $0.1273, against $0.2784 with the packet in front. That 54% saving came from writing the manual once and reading it for claims two and three. Both results are single runs, and repeat runs can differ.

**4. Send less.** Caching discounts repeated tokens, whereas progressive disclosure keeps unneeded ones out of the request. Give the model the essentials upfront and leave other material reachable, for example behind a tool. Retrieval wins when reference text is large and rarely consulted; if most calls need it, a cached system prompt is cheaper.